Henrik is about to rewrite his incident-summary skill for Claude Code. The test report says the skill was used, yet the plugin scored worse than having no plugin at all, and the summaries look correct when he reads them.

When `claude plugin eval` (Claude Code v2.1.269 or later) shows a passing `tool_used: Skill` grader together with a negative `Δ`, the judge is the first suspect, ahead of the plugin. `Δ` is the score with the plugin minus the score without it. A small judge model can mark a correct answer wrong because it's formatted differently from what the rubric describes, such as a table where the rubric mentions bullets.

Henrik should re-run with a different judge:

```bash
claude plugin eval . --judge-model sonnet
```

He should also tighten the rubric so that formatting doesn't decide the verdict.